**Catching a Claude stream that ends early and silently (Python)**

Some interrupted Messages API streams raise nothing: the loop finishes and the reply is cut short. To treat them like error events and dropped connections, Python code inspects the final message and raises an exception of its own. The sign to look for is `final.stop_reason is None`. In the code below, `...` stands for the `model`, `max_tokens` and `messages` arguments, and `httpx2` installs with SDK 1.0 and later (earlier versions use `httpx`). The handler can then resume a text reply on Claude 4.6 and later models.

```python
class Interrupted(Exception):
    """An error this script raises itself."""

try:
    with client.messages.stream(...) as stream:
        for text in stream.text_stream:
            partial += text
        final = stream.get_final_message()
        if final.stop_reason is None:
            raise Interrupted("ended early")
except (anthropic.APIError, httpx2.TransportError, Interrupted) as error:
    print(f"\n[interrupted: {error}]")
```